**Tool use, structured outputs and Skills on Claude Models on Google Cloud (Anthropic managed)**

Claude Models on Google Cloud (Anthropic managed), the Claude API operated by Anthropic for Google Cloud projects, supports custom tools, including async tools. Forced tool use, parallel tool use and programmatic tool calling are available as well. Structured outputs are supported together with strict tool use and the typed structured output helpers. Agent Skills come in both kinds, custom Skills and pre-built Agent Skills. The tool runner is in beta, as is the MCP connector with its client-side MCP helpers.